# Glossary: five names that appear in the MCP tunnels quickstart

MCP tunnels on Claude Platform (research preview) let Claude call a private MCP server while nothing listens on a public port. The local Docker Compose quickstart reuses a small vocabulary across its files and the Claude Console.

**Proxy.** The `mcp-proxy` container. It reads `config/mcp-proxy.yaml`, which has exactly four top-level keys:

```yaml
listen_addr: ":8080"
tunnel_domain: ${TUNNEL_DOMAIN}
tls:
  cert_file: /data/tls.crt
  key_file: /data/tls.key
routes:
  echo: http://hello-mcp:9000
```

**Tunnel domain.** The **Domain** value shown for the tunnel in the Console. The shell fills `tunnel_domain` from the `TUNNEL_DOMAIN` variable when the config is written.

**cloudflared.** The second container of the tunnel stack. It runs `tunnel --no-autoupdate run --url http://localhost:8080`, receives `TUNNEL_TOKEN` through `environment`, and sets `network_mode: "service:mcp-proxy"` and `restart: unless-stopped`. The 8080 in its URL is the same port as the proxy's `listen_addr`.

**Route.** One entry under `routes`. The left side, `echo`, is the subdomain that Claude calls. The right side is the target: `hello-mcp` is the Compose service name of the sample server, and 9000 is the port on which `hello_server.py` listens.

**Subdomain and Path.** The two fields to complete when attaching the server to an agent in the Console. Click **MCP server** under **MCP servers**, pick the tunnel, then enter `echo` as **Subdomain** and `mcp` as **Path**. Together they correspond to `https://echo.<your-tunnel-domain>/mcp`.